# Briefing for maintenance leads: the morning report without a CMMS connector

**Subject.** The daily-production-report skill in Anthropic's Claude for Manufacturing plugin, at a plant where Limble is not included or no CMMS connector is live. A CMMS is the system that holds maintenance work orders. When connected, the skill reads it for work orders in progress, and Limble is the worked example.

**What is lost.** One line of the report, "maintenance work orders in progress". The skill classes this degradation as minor.

**What replaces it.** Where a maintenance export exists, Claude is directed to fill the line from that export. Where none exists, Claude omits the line and says that it has done so. An empty section with no explanation is ruled out, since it reads as "no open maintenance" rather than "we could not see it."

**Effect on the overnight run.** The skill is step 2 of Chain 3, "Morning plant pulse (scheduled)", where it follows `data-consolidate`. It describes Chain 3 as "unaffected in any meaningful way" by the missing connector. The reasoning is that the chain is an overnight batch, so the cadence of exports is already the right cadence for it.

**How readers are told.** The report has a required freshness banner, which sits directly under the safety blocks. Without a live connector, that banner names maintenance as export-sourced, so that nobody assumes the maintenance data is live.

**Approvals.** Chain 3 is the plugin's only scheduled chain. It is read-only throughout, and for that reason it needs no approval gate.